**Bringing back "clear context" in Claude Code plan mode**

Users who noticed the "clear context" option missing from plan mode were seeing a deliberate change. Claude Code 2.1.81 (March 20, 2026) hid the option by default rather than removing it. Anyone who wanted to see it again could add one setting with the value `true`, named `showClearContextOnPlanAccept`:

```json
"showClearContextOnPlanAccept": true
```